A back end can tell a customer who once linked and no longer has a connection from one who never linked to its app in Claude Platform OAuth (beta). The first case, **Unlinked** in the Claude Console, comes back from the API as `disconnected`. The second, **Not linked**, comes back as `not_connected`. An active connection, **Linked**, is `connected`. All three values arrive in `connection_status.type`, returned by `GET /v1/user_profiles/{id}`.